**Q: Before I go digging in Claude's settings, what does the Active sessions list actually tell me about each login? Is there enough to work out which device is which?**

Every entry in Claude's Active sessions list, found under Settings > Account, displays four kinds of information:

- **Device and browser:** the browser and operating system used, such as "Chrome on macOS."
- **Location:** an approximate geographic location based on IP address.
- **Updated:** when the session was last used or modified by a policy change. The updated Settings layout labels this "Last active."
- **Current session:** a badge that marks the session you're using right now.

Compare those details with the devices you own and the places you've used them. In the updated Settings layout, the list itself is titled "Where you're logged in."